Swapping beta headers, switching the user profile or editing a complete block is not allowed when a Claude API client continues a stopped turn with a resumption token. The same restriction covers every request field outside a small permitted set such as `service_tier` and `server_timeout_minutes`. The most recent `container` ID is exempt, as are the particular changes spelled out for refusals and fallback and for use alongside other features. This keep-it-the-same rule belongs to resuming requests in the Resumable Messages beta.